MCP Tunnels, the private beta feature that links Claude to MCP servers in a private network, requires the organization to deploy two components on its own side. The first is cloudflared, Cloudflare's tunnel agent. The second is the MCP Gateway, which Anthropic provides. Because cloudflared initiates an outbound-only connection to Cloudflare's edge, the organization opens no inbound ports in its firewall.